# Design note: time and cost in multiagent Managed Agents sessions

A multiagent session in Claude Managed Agents (beta) has several threads that can run concurrently, so "how long was it active?" has two answers.

The session's `usage` object gives the first. Its `active_seconds` accumulates whenever one or more threads are running, and overlapping activity counts a single time. Runtime cost is priced on this duration. The session's `stats` object has a field with the same name that totals each thread's individual active time. If two threads run for the same 60 seconds and nothing else runs, `usage` reports 60 and `stats` reports 120. A cost report should take the `usage` figure.

To see the overlap, use the session viewer in the Claude Console. Its zoomable timeline minimap draws one lane per thread. Picking a lane displays that thread, and picking a mark takes you to the matching event.

The viewer's resizable Inspector panel has five tabs (Session, Events, Tools, Resources, Threads), and two of them bear on cost. Threads lists each thread with status, context size and cost, and a selected thread shows details such as its agent, model, context usage and cost. Session shows details and metadata for the whole session, its cumulative cost over time and, where a budget is set, spend against that budget.

Each observation route has its own role in this design. The viewer shows what the agents did with no code required. The `usage` totals, spelled `Usage` in the C# and Go SDKs, show consumption. OpenTelemetry tracing carries turns, model requests and tool uses into your observability platform.